`anthropic-java-google-cloud` and `anthropic-java-vertex` are separate cloud artifacts of the Anthropic Java SDK, although both are installed the same way: next to `anthropic-java`, with a matching version. Claude Models on Google Cloud (Anthropic managed) is served by `anthropic-java-google-cloud`, and that artifact is in beta. A Gradle project with the base line shown here would add it at `3.24.0`.

```groovy
implementation("com.anthropic:anthropic-java:3.24.0")
```